**Send Events in a Bedrock session without S3**

Send Events (`POST /anthropic/v1/sessions/{session_id}/events`) can block and can fail in one kind of Managed Agents session on Amazon Bedrock: a session with no S3 resource and no S3 skills folder. For that session, the beta API's request can wait for the sandbox, and it can fail if the sandbox does not start.